**Why one Claude Code mod can shut others out**

When several Claude Code mods handle one event, such as a tool call, one of them gets the event first, gets the result last, and can keep the rest from running by never calling its `next` handler. That mod is the first, outermost link in the middleware chain, the single sequence that all hooks on an event form. Control passes inward with each `next` call until Claude Code's own behavior runs at the end. The power works in one direction only: a mod further in cannot hide the event from a mod ahead of it.